The QuickDesign skill forbids Claude from adding a missing brand to the Spy Brands ad library on its own initiative; every add must first pass through an `AskUserQuestion` confirmation. The skill gives several reasons. `quickdesign spy add` is a paid endpoint that requires authentication and has no rate limit. Each call hits Meta Ad Library and inserts a row in a public database. A brand added by mistake has to be cleaned up by hand until `spy remove` ships.